A product manager has collected design guidance for her team and asks whether someone must remember to paste it in each time they request a new page. According to Anthropic's article "Improving frontend design through Skills," dated November 12, 2025, they need not, provided two things are in place. Claude must be equipped with skills, meaning documents of instructions and domain knowledge stored in a designated directory, and it must have the tools needed to read them. Under those conditions Claude can identify and load the relevant skill autonomously, based on the task at hand. Anthropic's example matches her case: asked to build a landing page or create a React component, Claude can load a frontend design skill and apply its instructions just-in-time.